**Troubleshooting: `400 Bad Request` and missing images on Claude in Microsoft Foundry**

Claude deployments in Microsoft Foundry are either hosted on Azure (inference on Azure infrastructure) or hosted on Anthropic (inference on Anthropic infrastructure). The symptoms below can come from the narrower feature set of Azure hosting.

**Symptom: a request that uses the Files API, code execution, programmatic tool calling or Agent Skills returns `400 Bad Request`.**
Check the deployment's hosting option. These four features are unsupported when hosted on Azure, and the 400 is intentional. Send the request to a deployment hosted on Anthropic, where they are available. Claude Code handles the difference itself by detecting Azure hosting and adapting its features.

**Symptom: web search or web fetch returns a 400.**
Look at the tool version. Azure-hosted deployments accept nothing later than `web_search_20250305` for search and `web_fetch_20250910` for fetch. Either drop back to those versions, which lack cache bypass, response inclusion and dynamic filtering, or move to Anthropic hosting to keep the later ones.

**Symptom: the call succeeds, but an image from an MCP tool has become text.**
Deployments hosted on Azure make this substitution silently. No error status marks it, so error handling alone will not reveal it.

**If none of these explains the failure,** collect two identifiers from the HTTP response headers before contacting support: `request-id` and `apim-request-id`. The second belongs to Azure API Management. Supplying the pair lets the teams locate and investigate your request across Anthropic and Azure systems.